Automated pipelines from bench to submission on a modern platform mark the most mature data setup for a life sciences organization, above a centralized warehouse with basic governance and lineage tracking, and far above siloed lab, clinical and manufacturing systems fed by manual entry. On the technology side, cloud-native systems, a strong engineering team and real-time data access outrank hybrid cloud with basic DevOps and some API integrations, which in turn outranks legacy LIMS and ERP systems with limited cloud adoption. Anthropic sets out both ladders as the data infrastructure and technical capabilities dimensions of its Life Sciences AI Adoption Index.